**Flashcards: fast mode on Claude Opus models, May 2026**

**Card 1. What does fast mode trade?**
When it reached Claude Opus 4.7 on May 12, 2026 as a research preview, it gave significantly faster output token generation in exchange for premium pricing.

**Card 2. Which three pieces made a Claude Opus 4.7 fast mode request?**
Two body fields and the `fast-mode-2026-02-01` beta header. The fields were:

```json
{
  "model": "claude-opus-4-7",
  "speed": "fast"
}
```

**Card 3. Did the commercial terms differ from Claude Opus 4.6 fast mode?**
They did not. Pricing, rate limits and waitlist access for Claude Opus 4.7 matched those of Claude Opus 4.6 fast mode.

**Card 4. What happened to Claude Opus 4.6 fast mode?**
Anthropic deprecated it on May 28, 2026, with removal approximately 30 days after launch. The migration targets were fast mode for Claude Opus 4.8 and fast mode for Claude Opus 4.7.

**Card 5. Claude Opus 4.8 had a 1M token context window by default on four platforms. Was fast mode on all four?**
No. At the May 28, 2026 launch, the 1M default covered the Claude API, Amazon Bedrock, Google Cloud and Microsoft Foundry, while fast mode for Claude Opus 4.8 was a research preview limited to the Claude API.

**Card 6. Who got fast mode by default in Claude Code?**
Max plan users did, on Claude Opus 4.8, from May 28, 2026.

**Card 7. What else changed in Claude Code that day?**
Auto mode opened to more users for long-running tasks, and Workflows, which define and run multistep agentic plans, appeared as a research preview.